Subscribers on Claude's Pro, Max and Ultra plans can enable the scientific research tools for themselves in three moves: open claude.ai/science, choose the option to turn the feature on, and complete the setup steps that follow. The option is labeled **Turn on Claude Science**, and the feature it enables, Claude Science, is in beta. Afterward it is usable in chat on the web, desktop and mobile.